**Four misconceptions about customer-owned storage in EFS**

Teams adopting Enterprise Frontier Safeguards (EFS), which is in beta, can draw the wrong conclusions from the phrase "your own bucket." Each claim below is false.

*"It's our bucket, so we can open everything in it."* Sealed Safety Data, meaning prompts, responses, and model reasoning encrypted in Anthropic's format, stays unreadable to your team even in storage you own. It's there for automated safety monitoring.

*"Anthropic can write to the bucket, so it can read all of it."* Its access is narrower. Anthropic can read Safety Cases and the Safety Case Responses your team writes; on Amazon S3 it does so through the review role. Anthropic's identities can't read your Transcripts, which are the readable copies of prompts and responses, and they can't write or change your Safety Case Responses.

*"Once Safety Cases land in our bucket, that's the only record."* Regardless of where Safety Cases are delivered, Anthropic keeps its own record of Safety Correspondence (Safety Cases, Safety Notices, and Safety Case Responses). Authorized Anthropic personnel can read that record. It contains no prompts and no responses.

*"We'll take Safety Cases in the bucket and skip Transcripts."* That combination isn't offered. Transcripts and Safety Cases go to one and the same bucket, and selecting one means selecting the other. The reverse request, Transcripts without Safety Cases, is unavailable for the same reason.